**Which organization needs beta access?**

Setup for Claude Models on Google Cloud (Anthropic managed) produces a new Anthropic organization, distinct from earlier ones such as a Claude Enterprise organization. That separation matters when a team wants a feature that only some organizations can use. The newly created organization has to hold access in its own right. The rule applies to those beta features that are open only to selected organizations.